**Q: What happens when an owner turns down a credential that someone sent in through an agent proxy link? Does it hang around disabled, and can I still see who sent it?**

It doesn't stay. When an organization owner rejects a credential submitted through an agent proxy provisioning link (the one-time link that lets a non-owner teammate submit one), the credential and its disabled rule are deleted and the link is revoked.

The Compliance API (`GET /v1/compliance/activities`) records this as `ccr_agent_proxy_provisioning_credential_rejected`. Its `actor` is the owner who rejected the credential. The submitter is kept for attribution in `submitted_by_user_id`, a tagged account ID such as `"user_01HX..."`. The activity also includes `credential_id` (such as `"apc_01HX..."`), `link_id`, `profile_id`, and the `rule_id` of the deleted disabled rule.